**What a reload of the bootstrap `skills` array downloads**

A reload of the `skills` array, which also happens at each scheduled bootstrap call, makes Claude for M365 (the Claude Office add-ins on third-party platform deployments) download the `url` of each admin-provisioned skill within the 200-skill limit. Two kinds of entry are skipped: those with inline `content`, and those whose `sha256` matches the value from when the pane last loaded that skill, in which case the pane keeps its copy. A freshly loaded pane holds no copies, so it downloads the `url` of each skill within the limit.